Evidence about a machine failure is sometimes thin: a close-out note may say only "fixed," "repaired" or "OK now," a photo may be unclear, or two causes may fit equally well. The prescribed handling is an honest report of coverage instead of reading too much into the notes, a description of what the photo shows plus what it cannot distinguish, and both tied causes shown without a forced winner. Claude receives these instructions from the breakdown-diagnosis skill in the Claude for Manufacturing plugin.